Which upgrade instructions apply to an older Haiku integration depends on how it calls Claude. An agent running on Claude Managed Agents uses the steps for moving an agent to a new model. Code that sends Messages API requests directly uses the Claude Haiku 5.5 migration guide. Within that guide, a project on Claude Haiku 4.5 finishes after the first checklist group, which applies to every starting model, while a project on Claude Haiku 3 or Claude Haiku 3.5 continues into the additional changes for those earlier versions.